**Must I define the memory tool as a custom `ToolParam`?**

*A teammate says Go has no type for Claude's memory tool and that we have to write the name and schema ourselves. True?*

Your teammate is mistaken. The Anthropic Go SDK provides the memory tool as `MemoryTool20250818Param`. It is one of the Anthropic-defined tools and follows their naming scheme, with a version suffix (`20250818`) and a `Param` ending. Its `Name` and `Type` fields are `constant.*` types whose zero values marshal correctly, so an empty literal is enough:

```go
memory := anthropic.MemoryTool20250818Param{}
```

For the request's `Tools` slice, wrap it in `anthropic.ToolUnionParam` using the `Of*` field that matches the memory tool. The `OfTool` field is the one meant for custom `ToolParam` definitions.